**Listing a Tres Finance organization's wallets**

An organization's wallets on Tres Finance are fetched as internal accounts, up to 500 per request, with `offset` used for further pages once `totalCount` passes 500:

```graphql
query {
  internalAccount(limit: 500) {
    totalCount
    results { id parentPlatform identifier name tags }
  }
}
```

Each result becomes a line shaped `<parentPlatform>:<identifier> (<name>) [tags: ...]`, placed beneath the heading `WALLETS (N total):`. The output is `wallets.txt`, as specified by the `tres-erp-rule-suggestions` skill in the TRES Finance plugin for Claude Code.